One failed credential refresh should page on-call staff once, however many times the notification is delivered. Claude Managed Agents webhooks can be retried, so a handler that acts on every POST may repeat its side effects. The safeguard is memory: keep a record of handled events, and answer a repeat with status 204 before any action runs. The value to record is per event rather than per delivery, and the object returned by `client.beta.webhooks.unwrap()` (Python, beta) exposes it as `event.id`.